In a real estate listing tool, a single helper function builds every Claude API request and always stamps it with who should pay. Now the team wants to reuse that helper for a bulk job that rewrites old listings, with the cost falling on the company itself.

The bulk job is a message batch, and the stamp is the `billing_policy` field of Linked billing (beta), which lets a customer's Claude organization pay. A batch request becomes self-paid in either of two ways:

- Set `bill_to` to `self`. The request still sends `billing_policy`, so the `user-profiles-billing-2026-10-01` beta header is needed.
- Omit `billing_policy` altogether.

Both ways bill your own organization as usual. Neither option is open to an organization that Anthropic has limited to billing customers, because such an organization can't use Message Batches.